**I keep personal preferences in `~/.claude/CLAUDE.md`, and my company pushes a managed CLAUDE.md too. I assume either one blocks AGENTS.md, so do I have to delete mine?**

No, keep it. Claude Code (v2.1.277 or later) decides by default whether to read `AGENTS.md` by looking for a `CLAUDE.md`, `.claude/CLAUDE.md`, or `CLAUDE.local.md` in the working directory or above it. Three kinds of files are left out of that check: your user-level `~/.claude/CLAUDE.md`, your organization's managed `CLAUDE.md`, and the rule files in `.claude/rules/`. All three keep loading alongside `AGENTS.md`. In a repository that has only an `AGENTS.md`, Claude therefore gets the project instructions from it together with your personal file, the company file, and your rules.